`allow_mcp_servers` and `allow_package_managers` can accompany `allowed_hosts` in one `limited` networking block of a Claude Managed Agents (beta) cloud environment. The list names permitted hosts, and the two booleans allow MCP server and package manager access on top of it. This Python call uses all three with one API host:

```python
environment = client.beta.environments.create(
    name="api-access",
    config={
        "type": "cloud",
        "networking": {
            "type": "limited",
            "allowed_hosts": ["api.example.com"],
            "allow_mcp_servers": True,
            "allow_package_managers": True,
        },
    },
)
```